When two accounts in an internal investigation disagree, the memo is supposed to show it: "present the conflict directly — do not smooth it over." The same narrative ties its statements to the investigation log through bracketed entry IDs and includes quotes from significant documents. Each allegation gets its own section, so the evidence is grouped by issue instead of by witness or by date alone. These instructions to Claude govern Factual Findings in the internal-investigation skill of Anthropic's employment-legal plugin, in the claude-for-legal GitHub repository.